**Asking Claude for an Excel workbook of user feedback**

*I thought Claude only gave text summaries. My team lives in spreadsheets, so I need something we can sort through ourselves.*

Claude can build an Excel workbook that organizes your feedback by theme, and you can specify how it should look and work. Useful requests include filters for digging into specific issues, the source of each item, professional formatting and frozen headers. A prompt like this covers them all:

```
Create a data workbook (Excel) organizing all the feedback by theme with filters so I can dig into specific issues. Include the source for each piece of feedback (Intercom, NPS, or interview) and use professional formatting with frozen headers
```

Swap in the names of your own feedback sources where they differ.